A hotel concierge agent remembers guest tastes in one collection of notes and local restaurant tips in another. Its Java backend needs to know where each collection sits on the machine that runs the agent's tools, and the developer has been gluing folder names together by hand.

Those collections are memory stores in Claude Managed Agents (beta). On a self-hosted sandbox, every store attached to a session gets a local copy in a directory of its own, following the pattern `/mnt/memory/<store>/`. A store of user preferences, for example, appears at `/mnt/memory/user-preferences/`.

Building the path by hand is unnecessary, because the API returns it in full on the session's memory store resource. The field is `mount_path`, spelled `mountPath` in Java and PHP and `MountPath` in C# and Go. The Java developer reads `mountPath` for each store. A macOS host has to be prepared first before memory stores can be used.